**Planning before generating: how synthetic test inputs become realistic**

A prompt template is a prompt with placeholders in double curly braces, such as `{{DOCUMENTS}}` or `{{QUESTION}}`. These placeholders are its variables. The Claude Cookbook recipe "Generate synthetic test data for your prompt template", published August 16, 2024, is a Python notebook that uses the Claude API to invent values for those variables, so that a template can be tested without real inputs.

Claude does not start with the values. It first writes a `<planning>` block, which goes through the variables one at a time and asks two things of each: who would supply this value in production, and what would a realistic one look like?

The recipe's example is a customer support bot for Acme Corporation that answers from policy documents. The notebook sets `MODEL_NAME` to `claude-sonnet-5-5`. In the example output, Claude reasoned that the QUESTION variable would come from a human customer typing into a chat widget or support form. From that origin it derived a style: casual, one to a few sentences long, and perhaps carrying a bit of frustration or missing some context.

The same plan also considered what makes a question useful as a test. It said that a good question needs information from more than one policy section and contains a wrinkle, for instance an item bought on sale or a return attempted outside the window. The purpose it gave was to check whether the bot reads the policies carefully instead of just matching keywords.